**Q: Claude Code is asking me to approve the key in `ANTHROPIC_API_KEY`. We use a company gateway. Approve or not?**

Approve it if the key is your developer key and your LLM gateway is one that reads the `x-api-key` header. Claude Code shows this approval prompt one time.

The header matters because it decides which variable holds the gateway credential. `ANTHROPIC_API_KEY` is the variable for an `x-api-key` gateway, while `ANTHROPIC_AUTH_TOKEN` is the one for a bearer-token gateway. If you're unsure which kind your organization runs, or whether the key is the one issued to you, compare it with the values that your administrator handed out.